**Q: If I bring a problem to the MCP Financial Services Interest Group, will they start designing a protocol change for it?**

Not as a first step. The Financial Services Interest Group (FSIG) of the Model Context Protocol (MCP) community works in a default order. It begins by asking how existing MCP primitives, together with industry patterns that can be shared publicly, already address the problem you raised. Only what is still unsolved after that counts as a protocol gap, and FSIG takes such a gap to the appropriate Working Group (WG), the group responsible for that technical area. So expect the first discussion to be about what you can do with MCP as it stands, and a referral to a WG if something is truly missing.